A `tool_result` message in the Claude API carries the outcome of a user-defined tool back to Claude, and it can report failure as well as success. When the tool's execution fails, the application sets this field on the result:

```json
"is_error": true
```

The flag should be paired with an informative error message that says what went wrong. Given such a result, Claude will typically acknowledge the error and then either try a different approach or ask for clarification.